Tomás is building a desktop agent app and keeps a hand-written lookup table that pairs each instruction bundle's main file with the address of its folder. Every new bundle means another row, and he is never sure whether folder addresses should end in a slash.

The table is unnecessary for skills served under SEP-2640, the Model Context Protocol (MCP) Skills Extension (created 2026-04-23, status Final). A skill is a directory of workflow instructions for an agent, and it must contain a `SKILL.md` at its root. That file is always addressable as `skill://<skill-path>/SKILL.md`. The root directory is `skill://<skill-path>`, which is the same URI with the `/SKILL.md` suffix removed and no trailing slash.

```
Main file:       skill://acme/billing/refunds/SKILL.md
Root directory:  skill://acme/billing/refunds
```

Tomás can derive either address from the other by adding or removing that suffix.